**Q: Claude apps gateway with a nonstandard IdP: loopback issuer, no PKCE, internal CA. Which settings?**

Each of the three cases has its own switch.

* **Loopback issuer**: an OpenID Connect issuer on a loopback address requires `CLAUDE_GATEWAY_ALLOW_LOOPBACK=1`. In production, the IdP must serve `/.well-known/openid-configuration` over HTTPS.
* **PKCE rejected**: if the identity provider rejects Proof Key for Code Exchange (PKCE), set `oidc.use_pkce: false`. The provider still has to support the authorization-code flow.
* **Private PKI**: if your certificates come from a private PKI, set `oidc.ca_cert_pem`.

The two `oidc` keys belong in `gateway.yaml`, which the gateway reads at boot. The PKCE setting looks like this:

```yaml
oidc:
  use_pkce: false
```